**When the `!` shell shortcut or a command is missing in VS Code**

If you need the `!` shell shortcut, or a command that the Claude Code VS Code extension doesn't offer, the place to find it is the Claude Code CLI, which you can run in VS Code's terminal. Conversation history and Claude Code settings are common to both, so the task can carry over. To pick up a chat panel conversation, run this in the folder where it started and select the conversation:

```
claude --resume
```